Whenever an archive search completes, a genealogy site inserts a small automatic note, "Search finished", as a separate entry just ahead of the records it found. The note adds nothing that the records don't already show, and requests that contain it fail.

The search is an async tool call on the Claude Messages API: a `tool_result` with `status: "running"` answered it first, and the records arrive as a late result. The note occupies a standalone `user` message immediately before that result. Consecutive `user` messages are merged, so the note comes first and the API returns the 400 error `` `tool_result` blocks must come before other content ``.

Deleting that standalone message is a valid fix, and it suits a throwaway note. For content that Claude should still read, such as a researcher's question about a great-grandmother's surname, the alternative is to place it after the results.